Tunde teaches at a coding bootcamp and is building a practice assistant for students, with one version in TypeScript and one in Python. So far he has glued his role description to the front of every user message. He would prefer to state the role once, in a setting meant for it.

The Claude Agent SDK accepts a custom system prompt, the standing instructions for the agent, as a plain string. In TypeScript it goes in `options.systemPrompt`, and in Python it is the `system_prompt` argument of `ClaudeAgentOptions`:

```typescript
const customResult = query({
  prompt: "Hello",
  options: {
    systemPrompt: "You are a helpful coding assistant"
  }
});
```

```python
async for message in query(
    prompt="Hello",
    options=ClaudeAgentOptions(system_prompt="You are a helpful coding assistant"),
):
    print(message)
```

If Tunde leaves the option out, v0.1.0 and later use a minimal system prompt by default, not Claude Code's.